A freelance developer is assembling a timeline for a client, an event-planning agency, showing its agent sessions from the earliest onward. His code fetches the list, finds the latest work at the top, and reverses the array afterward. That only reorders the page in hand.

List Sessions (`GET /v1/sessions`) in the Claude API's Managed Agents beta can sort in either direction. Results are ordered by `created_at`, the session's creation time. The optional `order` query parameter takes `asc` or `desc` and defaults to `desc`, newest first, which explains what he saw. For oldest first he sends `asc`:

```bash
curl "https://api.anthropic.com/v1/sessions?order=asc" \
    -H 'anthropic-version: 2026-10-21' \
    -H 'anthropic-beta: managed-agents-2026-04-01' \
    -H "Authorization: Bearer $ANTHROPIC_API_KEY"
```

A "recent activity" view for the same client can omit `order` and rely on the `desc` default.